**Automatic prompt caching with top-level `cache_control`**

A top-level `cache_control={"type": "ephemeral"}` argument to `client.messages.create(...)` turns on automatic prompt caching in the Anthropic Python SDK. The Claude API then caches the last cacheable block of the request. This is the simplest way to cache context that repeats between requests, such as a 50KB document held in the system prompt:

```python
response = client.messages.create(
    model="claude-opus-5-6",
    max_tokens=16000,
    cache_control={"type": "ephemeral"},
    system=large_document_text,  # e.g., 50KB of context
    messages=[{"role": "user", "content": "Summarize the key points"}]
)
```